**Q: If my Zoom bot shows up before the person it's joining for, how can I tell that failure apart from other join errors?**

Look at the error code. Zoom Meeting SDK v6.6.10 and later return `MEETING_FAIL_AUTHORIZED_USER_NOT_INMEETING` when a bot using an OBF (On-Behalf-Of) token tries to join before the authorizing user is in the meeting, according to the bot-authentication reference in the partner-built Zoom plugin.

The join fails because an OBF token ties the bot to a user who must be present. The reference's example detects the case with this check:

```javascript
if (error.code === 'MEETING_FAIL_AUTHORIZED_USER_NOT_INMEETING') {
```

It treats that code as a reason to wait and try again, and it rethrows any other error.